**I've heard Brian Impact Foundation was started by the person who founded Kakao. Is that true?**

Yes. Kakao founder Brian Beom-su Kim launched Brian Impact Foundation. In 2021 he pledged to give more than half of his $8.9 billion net worth to social causes. According to Anthropic's customer case study on the foundation, his aim in creating it was to support individuals and organizations that use technology, especially AI, to solve social problems. The $8.9 billion figure is his net worth as a whole; the pledge covered more than half of that amount.